**"I was told CMEK always needs Organization Admin and a bucket. True on Google Cloud?"**

Neither holds on Claude Models on Google Cloud (Anthropic managed). To set up a customer-managed key (CMEK, an encryption key you hold in your own key management service) there, the role you need is `roles/claude.admin`, which takes the place of Organization Admin. A bucket isn't required to use a key.

The entry point differs as well. Start in the Google Cloud console and open the Claude Console from there. Then work through the steps for your own key in the Add cloud resources instructions. Attaching a key is permanent, so confirm which key you want before you begin.